"Nobody replies to my cold emails" is a casual remark, yet it is one of the examples that the SuperMe plugin's Claude marketplace listing gives for questions about getting customers, launching or growing. Two more are "which channel should we test first" and "how do I get my first 10 customers". The SuperMe skill meant for these requests is `get-customers`.